**Q: Campaign mode in Zoom Contact Center: what's the sequence?**

The partner-built Zoom plugin for Claude (in Anthropic's knowledge-work-plugins repository) gives a five-step Campaign Mode pattern, in which the channel to launch is chosen from fetched campaign data:

1. Fetch campaigns with the campaign API key.
2. Pick a channel from `translatedCampaignChannels`.
3. Create the channel item with `useCampaignMode=true`.
4. Launch the service UI.
5. Release conflicting channel services when switching channels.

The last step applies when the integration moves from one channel to another. In the plugin's architecture, the channel services are Chat, Video, ZVA, and Scheduled Callback.